**If several reviewer threads flag the same bug in a Managed Agents coding session, who sorts that out? I figured the reviewers would just patch it.**

The lead sorts it out, and the reviewers patch nothing. In the engineering pattern with specialists in Claude Managed Agents (beta), the reviewers are read-only. The lead, which is the coordinating agent, makes the code change itself, sends the same review brief to several reviewer threads, and hands a test writer a self-contained brief.

When the reports come back, the lead de-duplicates the findings, so a bug reported three times becomes one item. It then checks each finding against the code. The fix and the summary both stay with the lead. The example "Concurrency reviewer" agent has only `read`, `glob` and `grep` enabled, and the "Test writer" is told not to edit non-test code.